Marcus has inherited a WordPress theme repository from a colleague who left. It has no ignore files, versions are bumped by hand, and there is no simple way to turn deployment on or off. Starting over is out of the question, since the theme is already in use.

The adopt command of WP Repo Standard, a plugin in the Claude marketplace, is meant for this case. It takes an existing WordPress plugin or theme repo and brings it up to the wordpress-plugin-boilerplate standard:

```
/wp-repo-standard:adopt
```

According to the listing, the additions include ignore files, automatic versioned releases and a deploy workflow with an on/off switch, among other things. These three correspond to the gaps Marcus found. Adopt accepts themes as well as plugins, so his repo qualifies. The plugin's separate `/wp-repo-standard:new` command is for starting a new plugin from the boilerplate.